**Model under test versus transcript reader**

The model under test is the one a Claude-powered app runs on while it is being scored. In the `/claude-api hillclimb` workflow, which improves an app over rounds against a fixed eval, there is a second role: reading the transcripts and proposing changes. Nothing requires the same model to fill both roles. Assigning a stronger model to the diagnostic role is often worth it. Claude, when running the workflow, may make this choice freely unless the user objects to it.